Shoppers use a bicycle marketplace's listing assistant around the clock, and the on-call developer wonders where live requests should go while a new workspace is being verified. Pausing the feature and routing a small slice of users to the new workspace are both on the whiteboard.

Neither matches the setup check for Enterprise Frontier Safeguards (EFS), the beta feature on Claude Models on Google Cloud (Anthropic managed). Live traffic keeps flowing to the workspaces the organization already uses, while the EFS workspace receives test requests only.

That arrangement lasts until 10 minutes after the first new object arrives under `safeguards-data/slab/` in the organization's folder of the bucket. Before the bucket selection takes effect, Sealed Safety Data might go to Anthropic-managed storage. If another workspace already writes to this bucket, the developer checks with the Anthropic account team before moving any real traffic.